**Background subagents and long shell commands (Claude Code 2.1.318)**

Background subagents in Claude Code move a shell command to the background once it has run for 3 minutes. Version 2.1.318 made this the behavior on all providers. Anthropic's changelog gives the reason for the change: it keeps the prompt cache from expiring while the command is still running.